`POST /v1/organizations/webhooks` creates an endpoint for organization webhooks (Claude API, beta). If the organization's default workspace uses a customer-managed encryption key, this one request encrypts the endpoint's `name`, `description`, and signing secret with that key. The two later write requests each cover part of that set. Any update sent to `POST /v1/organizations/webhooks/{webhook_endpoint_id}` encrypts `name` and `description`, while `POST /v1/organizations/webhooks/{webhook_endpoint_id}/regenerate_signing_secret` encrypts the signing secret.